**Does the `auto` permission policy handle MCP tools too, or only the agent's own? And can I see afterward what it decided?**

It handles both kinds. Claude Managed Agents added `auto` to its permission policies on September 10, 2026. Under this policy the server evaluates each agent tool call and each MCP tool call, with three possible outcomes: the call runs, the call is denied, or it pauses until you approve it. Your application still needs a way to respond to those pauses.

The decisions are visible in the events. Both `agent.tool_use` and `agent.mcp_tool_use` events report how the call was evaluated in an `evaluation` field, which sits alongside `evaluated_permission`.